**Decision guide: which Claude Code environment variable fits the situation (2.1.233 and 2.1.234)**

**The to-do tools have disappeared.** As of Claude Code 2.1.233, the todo/task-tracking tools (TaskCreate/Get/Update/List and TodoWrite) are no longer available on Opus 4.8, Sonnet 5, Fable 5, Mythos 5 and newer models. This setting brings them back:

```bash
export CLAUDE_CODE_ENABLE_TODO_TOOLS=1
```

**Goal check-ins are unwanted.** Version 2.1.234 made Claude check in on background tasks once they have kept a `/goal` waiting for 30+ minutes. This setting opts out:

```bash
export CLAUDE_CODE_GOAL_CHECKIN_MINUTES=0
```

A separate `/goal` change shipped in that release: the goal clears itself, with a notice, when a turn dies on an unrecoverable error. The changelog's examples are revoked auth, an exhausted credit balance and a context overflow.

**A build on Linux could run away and stall the session.** Use `CLAUDE_CODE_TOOL_MEMORY_LIMIT`, added in 2.1.233. It provides memory cgroup support for Bash tool commands on Linux, and it is opt-in.

**WebFetch's cache lifetime is too long or too short.** `CLAUDE_CODE_WEBFETCH_CACHE_TTL_MS`, also from 2.1.233, configures the TTL (time to live) of the WebFetch session URL cache. Its arrival left the default unchanged at 15 minutes.

**A host gives each session its own config directory.** The optional `CLAUDE_CODE_PROJECT_DIR_NAME`, added in 2.1.234, lets such a host choose a short name for the per-project transcript directory.

**A key should clear selected text.** This case calls for a keybinding rather than a variable. Version 2.1.234 added the `selection:clear` keybinding action, so a key can be bound to clear an in-app text selection, and the action also works in the agents view.